# Worked example: trimming an invoice-intake job on the Claude API

Suppliers upload invoices to a portal as photos, PDFs and spreadsheets. A Claude API job reads each one and writes a record, which the accounting team opens the following morning. The token profile points to four costs, and each has a lever that lowers spend without trading away model capability.

1. **Uploads have no size limit.** Unbounded user-supplied input calls for an ingestion gate. The job counts the tokens in each submission with token counting before deciding whether to send it on.
2. **Photos and documents sit whole in context.** The photos are downscaled to what reading an invoice requires. Tables and PDFs go through the Files API plus code execution, because line items have to be extracted and totals computed. The one-paragraph cover letters skip that route: with nothing to extract or compute, the code execution sandbox would only add tokens.
3. **Responses run long.** The prompt now specifies the output shape with an example record. `max_tokens` stays as a backstop, and a stop-sequence sentinel handles early exits, such as an upload that turns out not to be an invoice.
4. **Nobody is waiting.** Overnight work suits the Batch API. One step used a tool loop to look up supplier details, so the team pre-fetches those details and flattens the loop into a single request.

The fourth change has two exceptions to check. Batch processing is skipped when a user is waiting on the response, which rules out the portal's live "check my upload" button. It is also the wrong move if flattening changes how the model reasons, so the team compares pass rate and cost per task on its eval before keeping the change.